Agents across the whole customer relationship are the direction that Anthropic's sales team described itself as heading toward in an article dated September 30, 2026. Its author, sales development leader Carl Johnson, identified one system as the first step on that path. That system handles inbound sales conversations, answering questions and recommending a plan and seat count, and it is the buying agent that Anthropic built on Claude Managed Agents (beta).